A small studio runs a recipe-scaling agent for restaurant kitchens on Managed Agents with Claude Haiku 4.5. Nobody on the team asked the model to reason before answering, yet it does, and one developer wants to shrink the token allowance for that reasoning to a number of her choosing.

This behavior is by design. On Claude 4.5 models, Managed Agents turns on manual thinking itself. Manual thinking means Claude thinks against a token budget before it starts its answer, and in Managed Agents that budget is fixed: the developer can't change it.

The setting Managed Agents directs developers to is effort on the agent's model. If choosing an exact budget is essential, that is possible only on the Messages API, where Claude Haiku 4.5 accepts `thinking` set to `{"type": "enabled"}` with a `budget_tokens` of at least 1,024 and below `max_tokens`.